Mei is about to hand a finished A-versus-B test to the agent that explains the result, and she needs to know what to put in its prompt.

The Post-hoc Analyzer agent in the skill-creator plugin receives seven parameters in its prompt:

- `winner`: "A" or "B", taken from the blind comparison
- `winner_skill_path`: the skill that produced the winning output
- `winner_transcript_path`: the execution transcript for the winner
- `loser_skill_path`: the skill that produced the losing output
- `loser_transcript_path`: the execution transcript for the loser
- `comparison_result_path`: the blind comparator's output JSON
- `output_path`: where to save the analysis results

Each side thus gets a skill path and a transcript path. The analyzer reads those four paths along with the comparator's JSON, and it saves its findings at the location Mei gives in `output_path`.